A support engineer is hunting for an agent's saved conversation on a teammate's workstation. She converts the working directory `/Users/me/proj` to `-Users-me-proj`, opens the `projects/` folder in the custom config location, and sees a directory with an entirely different name.

Her teammate's setup defines `CLAUDE_CODE_PROJECT_DIR_NAME` beside `CLAUDE_CONFIG_DIR`. Normally, Claude Code stores session files (the `.jsonl` conversation histories that Claude Agent SDK runs also produce) in a directory named after the encoded working directory. With both variables set, the files are found under the name given by `CLAUDE_CODE_PROJECT_DIR_NAME` inside `$CLAUDE_CONFIG_DIR/projects/`. She should read that variable's value and open the directory that carries it.

The behavior has a version condition: it requires TypeScript Agent SDK v0.3.234 or later, or Python Agent SDK v0.2.140 or later.